Warehouse supervisors send Tomás all kinds of questions: why a shipment is late, which shelf holds a part, whether a reorder went out. He has written functions that look up orders, stock levels and carrier records, but his branching code for deciding which function to run, and in which order, keeps growing.

Tomás can build an agent with Claude instead. An agent gives Claude a goal and a set of tools, and expects Claude to figure out how to complete the goal through those tools. He would provide his three lookups as tools, pass along the supervisor's question as the goal, and leave the choice of steps to Claude. Any time a developer supplies tools and lets Claude work out how to complete a task, that is an agent in action. A workflow differs because its steps are predetermined.